Ask Claude is an internal knowledge assistant developed by Anthropic. It connects to all company documentation sources through MCP (Model Context Protocol) integrations. New hires use it during onboarding for questions they might hesitate to ask colleagues, like "What does this acronym stand for?" or "How do I get an employee verification letter?"